A worker that reads attacker-supplied text should never have held `drop`, says the README of the Claude for Healthcare contracts skill about the wildcard grant it used to have. An enumerated allowlist took its place, withholding `sql`, `write`, `drop` and both directory-accepting tools. Five engine tools remain: `doc_search`, `doc_text`, `shard_prompt`, and the only two that write, `find` and `coverage`. A general agent would carry none of these limits, which is why the sweep instructions won't swap one in when the plugin's readers are absent. The agent bound by the list is `documents-reader-mcp`.